**Worked example: one lookup table for Claude Haiku 5.5 model IDs**

A log-labeling tool has to run wherever its customers already buy cloud services, so its author needs the right identifier for Claude Haiku 5.5 on each platform. There are seven platforms. Two stand alone: Anthropic's Claude API and Microsoft Foundry. Three belong to AWS: Amazon Bedrock, Amazon Bedrock (bedrock-runtime), and Claude Platform on AWS. The last two are on Google Cloud, where Claude Models on Google Cloud comes in a Google managed form and an Anthropic managed form.

The author records the IDs in a plain Python dictionary, with keys of her own choosing:

```python
HAIKU_5_5_IDS = {
    "claude_api": "claude-haiku-5-5",
    "microsoft_foundry": "claude-haiku-5-5",
    "bedrock": "anthropic.claude-haiku-5-5",
    "bedrock_runtime": "global.anthropic.claude-haiku-5-5",
    "claude_platform_on_aws": "claude-haiku-5-5",
    "google_cloud_google_managed": "claude-haiku-5-5",
    "google_cloud_anthropic_managed": "claude-haiku-5-5",
}
```

Five entries share the short ID `claude-haiku-5-5`. Only the two Bedrock entries differ: Amazon Bedrock adds the prefix `anthropic.`, and Amazon Bedrock (bedrock-runtime) adds `global.anthropic.`. Knowing that a customer is "on AWS" therefore doesn't settle the ID, because the three AWS offerings use three different strings. A Google Cloud customer gets the same string whether Google or Anthropic manages the offering.

Her first draft also held constants for the 1M-token context window and the 128K-token maximum output. She drops them after learning that the Models API lets a program query a model's limits and capabilities, so the tool can ask for the values of Claude Haiku 5.5 from code.